Tomás leads a product team where more people now submit code than his senior engineers can read carefully. He worries that serious problems slip past and that changes land with whichever colleague happens to be free.

Heidi's answer is automated code review with Claude Code. Dr. Thomas Kelly, Heidi's co-founder and CEO, said in Anthropic's "The Claude Code guide for startups" (August 20, 2026): "We run automated code reviews against our vetted technical and compliance frameworks, flagging critical issues and routing suggested changes to the right reviewers before anything ships."

Three details matter in Kelly's account. The review measures code against frameworks Heidi has already vetted. It flags the critical issues and sends suggested changes to the appropriate reviewers. All of this happens before release. The guide uses Heidi to show that at these startups Claude Code reviews code as well as helping to generate it.